Amira, a translator, wants to control whether Claude searches online, and she isn't sure which row in her settings governs it. The answer in Claude Desktop on third-party (3P) depends on who runs the search.

Where the inference provider or gateway runs Web Search and the administrator's `disabledBuiltinTools` list doesn't name it, a **Web search** row appears and controls that tool.

Her company uses Amazon Bedrock, where Web Search isn't available natively, so its administrator configured the built-in web search, a server that lets the organization choose the search backend. That server has a row of its own under **Plugins > Your plugins > Show all** and under **Plugins** in the message box's **+** menu. Amira controls search from that row.